**Adopting agents, skills and deployments: what needs manual work per type?**

*We're importing all three kinds into the Anthropic Terraform provider this week and generating the HCL. I'd like to gather whatever Terraform can't fetch ahead of time.*

Each type has its own gap in the generated configuration:

* **Agents:** the URLs in `mcp_servers` come out `null`, since URLs are sensitive. Collect each server's URL.
* **Skills:** skill files can't be imported. Find the files, and add them in each skill's `file` blocks.
* **Deployments:** the secrets for a deployment's GitHub repository can't be imported. They go in its write-only arguments, the ones ending in `_wo`.

Put these values into the generated file (`generated.tf`) before you check with `terraform plan` and finish with `terraform apply`.